A volunteer who runs an animal shelter's website has just added a traffic reporting plugin to Claude, but none of the shelter's Google accounts are linked yet and he doesn't know where to begin. The plugin, Windsor.ai for Organic Traffic, includes a skill for this stage called `organic-traffic-get-started`. Its stated purpose is to set up the plugin and "get to a first answer." It covers signing in to the Windsor.ai organic traffic MCP server and connecting data sources such as Google Search Console, Google Analytics 4 (GA4) and Google Business Profile. The skill covers reconnecting as well as connecting, so it also applies later if the volunteer needs to link one of the shelter's accounts again.